A Compliance Access Key or an Admin API key can read Access Transparency events, the records of human access to covered content by Anthropic personnel. The procedure has two steps: turn on the Compliance API, and then read its Activity Feed with one of those keys. Order matters for the Admin API key. It has to be created after the Compliance API is on, because one created before that point can't read the feed.